**Seeing Claude project spend by charge code or client-matter number**

An organization that wants most of its Claude project spend grouped by charge code or client-matter number can attach those codes to its projects and view the spend per code. Anthropic introduced this ability as a beta for Enterprise accounts in a Claude changelog entry dated November 6, 2026. The feature is called project tags, and it belongs to Claude Enterprise.